Enforcing a brand voice across cold emails, enterprise proposals and LinkedIn posts requires deciding what stays fixed and what may change. Tribe AI's Brand Voice plugin for Claude Cowork keeps voice fixed and lets tone vary by context. Its README counts this among the key design decisions, presents it as a clear mental model for enforcement, and states it as "Voice is constant, tone flexes."